**Q: My understanding is that the McGovern Foundation's Grant Guardian mostly took over work that people used to do by hand in spreadsheets. Have I got that right?**

Yes. Anthropic's case study on the Patrick J. McGovern Foundation says that Grant Guardian, the foundation's Claude-based tool for reviewing nonprofit finances, replaced inefficient spreadsheet processes that were prone to manual error. It reports two other results alongside that one. The tool eliminated hours of manual work spent transcribing and cross-checking financial documents, and the foundation achieved consistent evaluation standards across all of its grant reviews. The reported gains therefore cover consistency between reviews as well as time saved on manual handling of documents.